"The AI-native SDLC playbook" from Anthropic describes two configurations with a single source of truth. With the repo as source of truth, markdown artifacts are the authoritative record and the legacy system references files within commits; the playbook says this can be one of the cleanest options for engineering-led organizations. With the legacy system as source of truth, Jira, ServiceNow or the requirements tool holds the record and the markdown files are working copies. Claude reads the record at the start of the session and writes the outcome back through an MCP connector in that same session.